**Two tracer providers in one process: which one gets the Claude spans?**

*Our .NET app builds two OpenTelemetry tracer providers. I believed the Anthropic SDK would need to be told which one to use, but I can't find where to choose.*

There's nothing to choose on the client, because the Anthropic C# SDK has no tracer-provider option. Routing is decided by the providers: the SDK's spans go to every tracer provider that adds `com.anthropic.sdk.csharp*` with `AddSource`. If both of your providers add it, both receive the spans. To send them to only one, add the source to that provider alone:

```csharp
using var tracerProvider = Sdk.CreateTracerProviderBuilder()
    .AddSource("com.anthropic.sdk.csharp*")
    .AddConsoleExporter()
    .Build();

AnthropicClient client = new();
```

The client is created with no reference to `tracerProvider`.